**One shared setup for five webhook-started providers**

Five webhook-started sandbox providers in anthropics/claude-quickstarts, Daytona among them, share a single setup directory, `managed-agents/self-hosted-sandboxes/webhook-demo/`. Setup therefore happens only once, no matter which provider is deployed. The directory declares a demo agent in `agents/webhook-demo.md` and a self-hosted environment in `environments/webhook-demo.yaml`. After a plan is displayed and approved, both resources are created and `claude-lock.json` stores their IDs. The command that does this, run from inside the directory, is `ant apply .`.